**Q: I'm writing types for the Compliance API export activities. One shared enum for `scope` across all three should work, right?**

Not if you want to match the schemas exactly, since the value lists differ. For `org_data_export_started`, `scope` lists three values: `"member_own_data"`, `"organization"` and `"unspecified"`. For `org_data_export_completed` and `org_data_export_accessed`, it lists only two: `"member_own_data"` and `"unspecified"`. The value `"organization"` appears solely on the started activity. An enum built from the completed or accessed schema would miss it when you parse started entries from GET `/v1/compliance/activities`. On all three activities `scope`, the breadth of the export, is optional and can be null, so allow for that as well.